An archivist's tool cross-references decades of shipping records and produces long annotated reports. It runs on Claude Opus 4.8, and the developer wants better results without a higher bill or a change of cloud provider.

Claude Opus 5 (`claude-opus-5`) fits. It launched on July 24, 2026, as a step-change improvement over Claude Opus 4.8, at $5 / $25 USD per MTok (million tokens), the same pricing as Claude Opus 4.8. Its 1M token context window is both the default and the maximum. It allows 128k max output tokens and has thinking on by default.

At launch it was available on the Claude API, Claude in Amazon Bedrock, Claude Platform on AWS, Claude Models on Google Cloud (Google managed), and Claude in Microsoft Foundry.